# Comparing four outputs of `pulse_compute.py`

Claude for Manufacturing, a plugin in Anthropic's `claude-plugins-official` repository, includes the morning-plant-pulse skill. Its compute engine, `pulse_compute.py`, reads the plant's exports once per pulse and writes several files. Four of them differ in who reads them and what they cover.

| File | What it holds | How it is used |
|---|---|---|
| `pulse_model.json` | The model the page is built from, including the `lockout` section | The Operations page is built from it |
| `periods.json` | Day, Week (Monday to Sunday) and Month-to-date roll-ups for every production day, with partial marking | Read by `render_short.py` for the short page |
| `figures-short-page.csv` | Every value in those roll-ups | Read by `render_short.py` for the short page |
| `day_records.json` | One record per production day the exports cover | Stored by Claude |

The two middle files exist for the short Operations page, described in `short-page.md`. A script reads them. The full page needs neither, and the skill tells Claude to keep both out of the reply.

`day_records.json` follows a contract: each record carries every field of `shared/contracts/pulse-day-record.md` and is keyed `<site>_<YYYY-MM-DD>`. The production day that was asked for has `backfilled: false`, and the remaining records are the first-run back-fill.

Within `pulse_model.json`, the `lockout` section holds both `assets` and `down`, the machines to lock out. The lockout list depends on what records say, such as the word *seized*. The `down` line names every other machine that is down regardless of what its records say, because wording varies too much to rely on.